The data conditions for Claude Fable 5.2 and Claude Mythos 5.2 at their November 9, 2026 launch covered thinking blocks and retention. Thinking blocks from either model worked only in the account that produced them or in an account linked to that one. Both models also required 30-day data retention. They were not available under zero data retention unless Anthropic expressly authorized it.